**An agent saves with fast mode, but its turns fail**

A successful save does not show that fast mode will work in self-hosted Claude Managed Agents. The server accepting fast mode for a model is one requirement, and the inference provider actually serving that model in fast mode is a second. If only the first is met, the agent is stored but turns can fail. The request comes from `speed` set to `"fast"` on the agent (written `Speed` in C# and Go), and that field should stay unset unless both requirements are satisfied.